The location of an app's Zoom Probe SDK assets is recorded in two environment variables. As the Zoom plugin's environment variables hub (a map of common `.env` keys in the anthropics/knowledge-work-plugins repository) describes it, the values are taken from the assets that the developer's app or CDN hosts, with bundler output paths as the alternative. The two keys are `PROBE_JS_URL` and `PROBE_WASM_URL`.